A brewery supply shop runs an order-help agent on self-hosted Claude Managed Agents. Its developer has been skimming conversations by hand for bad behavior and wants the server to do that review instead. Months ago, she limited the server's model credential to the one model that the agent uses.

Risk detection is the feature she needs: it checks the sessions of chosen agents and reports findings on the **Risk detection** page of the console on her server. One prerequisite involves that credential. The server's inference credential must be able to call Claude Haiku 5.5, whose model ID is `claude-haiku-5-5`, at the inference provider. She should confirm this access before turning the feature on, and Anthropic's risk detection availability details list what each provider needs. She also needs a server release that includes risk detection and the `admin` role.